**Our credentials are short-lived tokens from a vault. Can Claude Code fetch them itself instead of me exporting a key all day?**

Use the `apiKeyHelper` setting. It runs a shell script and takes the script's output as the credential, which fits dynamic or rotating credentials like your vault tokens.

Watch its rank when other credentials are present. Claude Code places `apiKeyHelper` output fourth: below cloud provider credentials, `ANTHROPIC_AUTH_TOKEN`, and `ANTHROPIC_API_KEY`, but above `CLAUDE_CODE_OAUTH_TOKEN`, profiles, and a `/login` subscription. A leftover `ANTHROPIC_AUTH_TOKEN` in your shell would therefore win over the helper.

The setting applies to the CLI and surfaces that wrap it, including the VS Code extension, the Agent SDK, and GitHub Actions. Claude Desktop and cloud sessions don't call it.